**Incident review: the Bedrock profile ID that nobody checked**

*Background.* Our gateway sells Claude access through Amazon Bedrock. Each customer is registered as a user profile, a record with a `uprof_` ID. Requests that carry the ID are attributed to that customer, so a safety enforcement action can apply to the customer instead of our whole organization.

*What happened.* A data import wrote a mistyped ID onto one customer record. The gateway sent it with every request, the requests succeeded, and our dashboards stayed green. An engineer found the typo later while reading the record.

*Why monitoring missed it.* We had treated success as validation. On Amazon Bedrock, and equally on Vertex AI, a successful response doesn't confirm that the ID matches any user profile, so a bad value can pass without notice.

*What we re-verified.* Attribution on Bedrock depends on three conditions, and we went through each:

1. Our AWS account has to be linked to the organization that holds the profiles, and the link has to exist before an ID is sent.
2. The ID travels as a top-level `user_profile_id` body field, and only some Bedrock models and endpoints take it. Elsewhere it can return a 400.
3. Success says nothing about whether the ID is right.

*Follow-ups.* The ID is now written to the customer record only from the response of `POST /v1/user_profiles`, and imports can't overwrite it. We also noted what each planned expansion must link first. Vertex AI needs the Google Cloud project linked. Microsoft Foundry needs the organization that holds the Foundry resource linked, and attribution there covers only deployments hosted on Anthropic.